A recap that should arrive each Monday morning does not need a fresh request every week. Any team member can ask Claude a single time to run it on a schedule, and Claude keeps doing so by itself. The task continues until a person stops it. This way of handing off recurring work in a workspace is part of Claude Tag.